At an architecture firm, two developers disagree about their project assistant on `claude-mythos-5`. One treats its spreadsheet know-how and its link to an outside service as the same kind of plug-in. The other thinks they differ but can't say where each belongs.

The Agent Skills architecture settles it by splitting an agent's configuration into three parts. First comes the core system prompt. Second are the equipped Skills, packaged instructions and resources such as bigquery, docx, nda-review, pdf, pptx and xlsx. Third are the equipped MCP servers, which connect to remote MCP servers elsewhere on the internet. The spreadsheet know-how is a Skill, and its directory contents live in the file system of the agent's virtual machine. A link made through MCP is an equipped MCP server whose counterpart runs remotely. Both kinds sit in the same configuration, next to the system prompt.